Platform credentials are what authenticate Compliance API calls on two platforms: Claude Platform on AWS and Claude Models on Google Cloud (Anthropic managed). Each uses its own credentials in place of a key. The Compliance Access Key (`sk-ant-api01-...`) and the Admin API key (`sk-ant-admin01-...`), the two key types that call `/v1/compliance/*` elsewhere, are not the authentication method on these platforms.